In the customer table of an architecture-spec assistant there is one column, "first qualified on," and the team plans to rely on it for every model. For Claude Opus 5.6, that column may not answer the right question.

The general rule on Claude Platform is that an end customer who was eligible for zero data retention (ZDR) when first served with it stays eligible, even after leaving Anthropic's eligibility list, unless Anthropic says otherwise. Claude Opus 5.6 sets a specific moment for the test: the end customer must be eligible when the platform first serves them with ZDR on or after February 1, 2027.

So for an architecture firm whose first such ZDR request falls on March 10, 2027, what counts for Claude Opus 5.6 is whether the firm meets Anthropic's eligibility criteria at that point.